Informal brand discussions, brand decisions and voice patterns that are still evolving can be found in team chat. To reach them, Tribe AI's Brand Voice plugin runs message searches for phrases like "brand update" and "brand voice", reads channel topics and descriptions for brand-related content, and seeks out channels named #creative, #style-guide, #brand-voice, #marketing or #brand. This is how the plugin's discover-brand skill approaches Slack.